**Q: Our owner switched Claude memory off for the whole organization. Can I turn it back on just for my account? Also, one of my projects still seems to remember things, which is confusing.**

You can't re-enable it yourself. When an owner turns memory off for a Claude Team or Enterprise organization, Claude stops using and saving memory for all users, and no user can turn it back on individually. Only an Owner or Primary Owner can restore it, in Organization settings > Capabilities.

What you're seeing in the project can be expected behavior, because some projects keep using their own project memory when organization memory is off. The organization setting also doesn't apply to Claude products that have their own memory, like Claude Tag and Claude Science.